**Q: The router prompt in the single-agent-loop-kit support desk seems to contradict itself about which specialist goes first. How did the audit deal with that?**

It put the conflict to the owners as an open question. The support-desk example plan in Anthropic's single-agent-loop-kit repository, from an audit dated 2026-10-08, flagged two clashes among the team rules in `router.md`. Line 17 says orders first while line 18 says shipping first, and the returns-first rule on line 19 works against mixed requests that cross more than one domain. The plan asked "Which wins?" and did not choose a winner itself. It also noted that most of this conflict disappears once there is no routing, which is where folding the subagents into one main agent leads.